A real estate site sent 8,000 listing rewrites to Claude as one asynchronous job. The import script assumes every entry holds new text, and it crashes on the first one that doesn't. The finance lead also asks whether the empty entries cost money.

In the Message Batches API, every Messages request in a batch has a result once processing has ended, but not every result holds a message. There are four result types:

- `succeeded`: the request worked, and the result includes the message.
- `errored`: an error occurred and no message was created.
- `canceled`: the user canceled the batch before this request reached the model.
- `expired`: the batch hit its 24-hour expiration before this request reached the model.

The script should branch on the result type and read text only from `succeeded` results. For finance, the answer is that `errored`, `canceled` and `expired` requests aren't billed.